`claude_code.skill_activated` is an OpenTelemetry event emitted by Claude Code. Version 2.1.126 changed it in two ways. The event now fires for slash commands that the user types, and it carries a new attribute named `invocation_trigger`. That attribute takes one of three values:

```
"user-slash"
"claude-proactive"
"nested-skill"
```